Two tickets landed on a developer at an agricultural equipment maker who is linking Claude to a parts database. The firewall team asks what to open and how traffic passes through the company's forward proxy. The release team asks what belongs in the chart's settings file. He had been answering both from one mixed note.

MCP tunnels in Claude Enterprise treat these as separate subjects:

- **Network requirements** cover hostnames, ports, and forward proxy settings. The firewall ticket belongs here.
- **Configuration** covers proxy settings and Helm chart values. The release ticket belongs here, since Helm commands use `values.yaml`.

The word "proxy" appears in both lists, so he notes that forward proxy settings fall under network requirements, and that the tunnel's own proxy image in the current release is `tunnel-gateway`. He also checks the organization's IP allowlist, which applies to connect tokens, so an install that uses one needs an entry.